On moving day at a coworking company, an admin tidies up old Slack channels at the same moment that a provisioning job adds Claude to a new building's channel. The job fails, although its values are valid.

The Claude Tag API, in beta for Claude Enterprise organizations only, returned `409` with `slack_channel_set_up_settings_conflict`, because another change overlapped the setup request. The message is one of three, where "place" means a channel or workspace:

```text
the settings changed while this request ran; read them again and retry
the place was removed while this request ran; read it again and retry
the channel changed while this request ran
```

The request stored no setting, apart from the reply mode exception. The overlapping change might have removed or replaced the channel, so the returned ID isn't reliable. If the job still needs the channel, it sends the setup request again.